The three settings on a `wag` credential are immutable: `mcp_server_url`, plus the optional `scope` and `aud_tenant`. This vault credential type configures workload authorization grants, the request-only Claude API beta that lets a Claude Managed Agents agent call an MCP server under its own identity. Once the credential exists, changing any of the three means replacing the credential. To learn which of the optional fields to fill in, consult the MCP server's documentation before you create it.